**403 when marking a customer as EFS eligible**

*Terse version: my request to mark a customer eligible for Enterprise Frontier Safeguards returns 403. Who fixes that?*

The answer depends on how your customers get Enterprise Frontier Safeguards (EFS). If they apply to Anthropic directly, your platform doesn't mark customers at all. The 403 error is then the expected result and needs no fix.

If your platform is meant to mark eligible customers, take the 403 error to your Anthropic account team. That is the prescribed fix for a 403 on a marking request. Before you contact them, confirm that you run the latest client SDK or `ant` CLI, since Anthropic's samples for marking customers need the latest version.